**`sendCommand` targets: everyone or one user**

`sendCommand` on the Zoom Video SDK command channel takes a user as its first argument, and that argument decides who gets the command. In the C++ Windows example of the Zoom plugin (Anthropic's knowledge-work-plugins repository), `nullptr` sends to all participants, while an `IZoomVideoSDKUser*` sends to that one participant. The command text is held in a `std::wstring` and passed with `c_str()`.

```cpp
m_cmdChannel->sendCommand(nullptr, command.c_str());  // all participants
m_cmdChannel->sendCommand(user, command.c_str());     // one participant
```